**Sonnet 5.5 or Opus 5.5 for a coding agent, if I leave both on default settings?**

Claude Opus 5.5 solves more and costs more. Anthropic ran both on its SWE-bench Pro subset, counted over 478 coding problems, with each model at its default effort level. Effort is a per-request setting that trades cost for intelligence, and the default is `medium` for Claude Opus 5.5 and `high` for Claude Sonnet 5.5. Claude Opus 5.5 solved about 5 percentage points more of the tasks than Claude Sonnet 5.5, for about twice the cost. At `medium`, Claude Opus 5.5 also did slightly more work per task than Claude Sonnet 5.5. The subset was selected to fit Anthropic's evaluation harness, so its scores are not comparable to the public SWE-bench Pro leaderboard.